A forty-item list of complaints landed in the channel of a team that builds a concert-ticketing chatbot on the Claude API. The team wanted to know whether its tests could tell a new prompt from the old one. Item 31 held the answer, and nobody read that far.

An eval audit report works best when it covers the handful of findings that matter for the decision being made. Listing every deviation from an ideal eval buries the important ones.

Item 31 concerned the noise floor, the half-width of the paired-difference 95% confidence interval on the target metric. For a pass rate it is roughly `1/sqrt(n·R)`, with n cases and R repetitions, so the team's 25 cases × 2 reps gives about ±14 points. The team hoped to detect a 5-point gain. A better report leads with that finding, adds the few others that bear on the prompt choice, and omits the rest.